**I assumed disconnecting a workspace in Claude Tag would also uninstall the Claude app from Slack. Ours is still there. Did something fail?**

Nothing failed. Disconnecting a Slack workspace from Claude Tag deliberately leaves the Slack app installed, together with its installation credential, which is the token the app uses to read and post in your workspace. That lets a workspace admin pair the workspace again later.

A few other things survive the disconnect as well. Bundles remain, since they belong to your Claude organization rather than to one workspace. Routines that members set up in one-to-one direct messages with Claude also remain. Whatever Claude posted in Slack stays in Slack, so delete it there if you want it gone.